**Why Slack selected Claude**

Slack selected Claude for its capability in human-like understanding and nuanced conversation analysis, according to Anthropic's case study on the company. The study says that Claude models are equipped to process the billions of messages and files flowing through the Slack platform daily. It describes the outcome as unstructured data transformed into knowledge that is accessible and actionable.